**Does speech get converted to text locally in Claude's Office add-in?**

No. Audio from a spoken prompt leaves the device as a stream and is converted to text by Anthropic's transcription service. That service runs on the infrastructure already behind dictation in the Claude apps. Streaming begins when the user starts dictation in Claude for M365, a feature that needs the desktop version of Excel, PowerPoint, Word, or Outlook and an organization using direct Claude authentication.